**Resumable Messages in a Message Batch: what pauses**

Resumable Messages, a beta feature of the Claude API (beta header `resumption-2026-10-08`), lets a request pause before Claude finishes its turn and continue afterward with a resumption token. In the Message Batches API, the pause belongs to the individual request that enabled the feature. The batch as a whole doesn't pause. Once the batch has ended, the developer can resume the unfinished turn by submitting it in a later batch.